**Inspect both the key and the bucket**

Most 400 codes on a Safety Cases API flagged message read name a single culprit: `cmek_key_disabled` for the customer-managed key, `storage_bucket_unreadable` for the bucket. One case leaves the question open. The refusal came from one of those two resources, but Anthropic can't determine which, so examining only one may miss the cause. The code for this case is `customer_storage_refusal_unattributed`.